A nonprofit treasurer reads a fundraising projection Claude drafted for her board. Suppose it ended with a single line asking whether the facts could be verified. She would have no idea which figure to look at.

That is the failure the discernment-nudge skill, part of Anthropic's anthropics/skills repository on GitHub, tells Claude to avoid. The skill's "nudge" is two or three follow-up questions placed after a substantive answer the user may act on. It states that generic prompts such as "Can you verify those facts?" defeat the purpose, because "the value is in the specificity." Each prompt should instead reference something concrete in the answer, such as a number, a named step or an assumption. For the treasurer, a useful prompt would name a particular figure in the projection or the assumption behind it.